**Mounted drive prompt: paths under `/Volumes`, `/System/Volumes` and `/mnt`**

Claude Code's mounted drive prompt, which appears on macOS, Linux and WSL, covers a recursive `rm` or `/*` removal of these path shapes. Each placeholder stands for exactly one path segment.

| Under | Shapes | Examples |
| :- | :- | :- |
| `/Volumes` | `/Volumes/<drive>`, `/Volumes/<drive>/<name>` | `/Volumes/USB`, `/Volumes/USB/build` |
| `/System/Volumes` | `/System/Volumes`, `/System/Volumes/<volume>`, `/System/Volumes/<volume>/<name>` | `/System/Volumes/Data` |
| `/mnt` | `/mnt/<name>`, `/mnt/<letter>/<name>` | `/mnt/data`, `/mnt/c/Users` |

The `/mnt/<letter>/<name>` shape applies under a one-letter mount such as WSL's `/mnt/c`. Paths under `/media` and `/run/media` have listed shapes as well.